Late in a sprint, Aisha wants her debugging assistant on Claude Opus 5 to dig deeper into a stubborn bug. She knows there is a setting for how hard Claude should think, and her first instinct is to place it right beside the `thinking` block in her Python request.

That placement is a known gotcha. On Claude Opus 5, the `effort` parameter controls how much Claude thinks before answering, and it goes inside `output_config`, not next to the `thinking` block:

```python
import anthropic

client = anthropic.Anthropic()

response = client.messages.create(
    model="claude-opus-5",
    max_tokens=16000,
    thinking={"type": "adaptive", "display": "summarized"},
    output_config={"effort": "xhigh"},
    messages=[{"role": "user", "content": "Find the bug in this function: ..."}],
)
```

The `thinking` parameter sets adaptive thinking, where Claude decides when to reason, and asks for the reasoning text. The depth is dialed separately through `output_config`, where `high` is the default.